**Making a tracker or journal in Claude that remembers entries**

A tracker is only useful if yesterday's entries are still there today. To build one in Claude, or a journal or a tool several people collaborate in, ask for an artifact that stores data between sessions. Artifacts are the editable, shareable things Claude creates, and storing data in them requires a Pro, Max, Ultra, Team, or Enterprise plan rather than Free. The feature works in Claude Desktop and in Claude on the web.